If OAuth authentication between Claude.ai and a Model Context Protocol (MCP) server broke after January 8, 2026, the stated remedy has two parts. The server should be updated to follow the standard OAuth discovery flow of the 2025-11-25 MCP Authorization specification, which means adding Protected Resource Metadata (PRM). Its authorization server metadata should also be checked, so that the OAuth endpoints are defined correctly and can be discovered through PRM. Both steps appear under "Action required" in a draft deprecation announcement in Anthropic's anthropics/claude-ai-mcp repository.